**Q: Batch results are still sitting in a customer's linked workspace. Grab them before or after archiving?**

Before. Once a workspace linked to a customer's user profile is archived on Claude Platform, you can no longer download or delete its files or message batch results. Archiving doesn't erase them either, so they stay there out of your reach. Download what you need and delete what you must erase first.

There is no way back, because archiving can't be undone. It also detaches the workspace's bucket, which matters for Enterprise Frontier Safeguards (EFS) customers with a customer-held bucket. And although it stops requests, it doesn't always do so at once, so stop sending them yourself beforehand.